**Terse question: HIPAA status for Claude API OpenTelemetry tracing?**

The status is "Not eligible". HIPAA organizations can still export metadata through OpenTelemetry API tracing, the feature that sends Claude API spans to an OTLP endpoint you register as a destination.

This can show up in the spans themselves. If a destination is set to the **Full content** mode but its spans contain no prompts or responses, a HIPAA or FERPA data-handling restriction with Anthropic might be the reason.

Keep the HIPAA status separate from zero data retention, which has its own status: eligible, with restrictions for Covered Models, and not available for Claude Managed Agents.